A translation agency's project assistant is moving to Claude Fable 5.2 with a dozen functions for glossaries, quotes and deadlines. The developer tries to add up the input size by hand, then finds that Anthropic's published per-model counts for the tool use system prompt have no entry for Fable 5.2. That prompt is the special one the Claude API adds automatically when `tools` is used.

Token counting fits this need. It estimates a request's input tokens with its tools included, and it also works for models missing from the published counts. The developer can count the request with all twelve tool definitions in place instead of borrowing a figure from another model, since listed counts differ widely by model. The result is an estimate of the input side; output tokens and any server-side tool charges are priced in addition.